Switching a retrieval application from `claude-sonnet-4-6` to `claude-sonnet-5-5`, or from `claude-opus-4-8` to `claude-mythos-5-2`, doesn't remove access to citable retrieved content. No model on Claude Platform is excluded from the feature that provides it. That feature is search results: content blocks of type `search_result`, each packaging a source identifier, a title and an array of text blocks for Claude to draw on and cite. Model choice can therefore rest on other needs of the application.